**Q: If I use `withRawResponse()` in the Anthropic Java SDK, I lose the typed `Message` and have to decode the JSON myself, don't I?**

You don't lose it. `withRawResponse()` is the prefix that exposes HTTP headers, the status code, and the raw body, and the `HttpResponseFor<Message>` it returns has a `parse()` method. Calling `parse()` deserializes the response into the Java class, so one request gives you both the HTTP details and the typed object:

```java
HttpResponseFor<Message> message = client.messages().withRawResponse().create(params);

int statusCode = message.statusCode();
Message parsedMessage = message.parse();
```

In this snippet, `client` is your `AnthropicClient`, `params` is a `MessageCreateParams`, and `HttpResponseFor` is imported from `com.anthropic.core.http`.